**"LiveSDK" and "Virtual Assistant" in Zoom's sample code**

"LiveSDK" and "Virtual Assistant" are the names used in the classes of Zoom's Android and iOS sample repositories, while the docs use "Virtual Agent". Samples Validation, a reference in the virtual-agent skill of the partner-built Zoom plugin for Claude (anthropics/knowledge-work-plugins), notes this mismatch among its caveats. Its guidance is: "Treat sample repos as implementation patterns, not canonical naming source."